Projects and artifacts kept together, and a single home on web and desktop for both chatting with Claude and delegating work to it, were two changes Anthropic introduced on July 7, 2026. They were part of the update that brought Claude Cowork, the product where Claude takes on a task until it is done, to mobile and web.